**Following the parent or running Claude Tag directly**

To make a Slack workspace or channel match its parent for both version and on-or-off state, clear its own setting entirely; in the **Claude Tag version** setting, the value that does this is **Inherit**. The **Slack** page, which sets the default for every workspace and channel, doesn't show that value. To have the workspace or channel run Claude Tag with bundles, skills, and custom instructions in effect, the value to pick is **New**.